The MongoDB cookbook's self-hosted sandbox for Claude Managed Agents needs Docker and the `ant` CLI on the host's PATH, at the same build pinned by `ARG ANT_VERSION` in the `Dockerfile`. The README installs version 1.10.0 from the anthropics/anthropic-cli GitHub releases. Starting the sandbox takes two exports and one script:

```sh
export ANTHROPIC_ENVIRONMENT_ID=env_...
export ANTHROPIC_ENVIRONMENT_KEY=sk-ant-oat...
./start.sh
```

After that, one creates a session pointing at that environment ID and sends it a message.